What a client sends and what it reads back are separate sets of names when paging a Claude API list with `page` cursors. Page size, position, and sort direction (where sorting is supported) travel in the request as the query parameters `limit`, `page`, and `order`. Cursors arrive in the response. The end of the results shows up as `null` in the `next_page` field. The start shows up as `null` in `prev_page`, a field that appears solely in responses from `GET /v1/sessions`, which belongs to the beta Sessions API.